**Q: I thought plugins from a marketplace that a user adds in the Claude tab stayed in that tab. Now they're running in Code sessions too?**

That changed in Claude Desktop v20.12914.0 (2026-12-31). From that release, most plugins from marketplaces that users add in the Claude tab also ran in Code sessions on the computer. This doesn't happen if `userPluginMarketplacesEnabled` is `false`, or if Claude Code's managed settings list allowed or blocked marketplaces.

Administrators can also limit how these marketplaces update. In the same release, setting `disableAutoUpdates` to `true` kept "Sync automatically" off for marketplaces that users add in the Claude tab, and `disableNonessentialTelemetry` did the same.